An IT administrator at a game studio has inherited the studio's Claude Code setup. Nobody left notes on which teams were given their own configuration or how those teams rank against each other, and he wants both answers at once.

One request to the beta Claude API supplies them. The endpoint is called List RBAC Group Claude Code Managed Settings:

```
GET /v1/organizations/claude_code/managed_settings/rbac_groups
```

It lists the RBAC Groups (role-based access control groups) that have Claude Code managed settings, so it tells him which groups carry their own configuration. The order also carries meaning: groups come back highest precedence first. The entry at the top of the list has the highest precedence, and the last entry has the lowest. The path contains no group ID, so he can make the call before he knows any of them.